Spotify identified, 5 or 6 years before Niklas Gustavsson's Office Hours interview with Boris Cherny, that its code base was growing about seven times faster than the number of engineers supporting it. Gustavsson said the company responded by trying to automate as much maintenance as possible. Much of that was dull work, such as migrating to the latest Java version or updating a library, and a lot of it was moving from one API to another across all of the code.